**Runbook: the office has a new IP address and Claude requests are blocked**

Use this runbook when your organization's IP allowlist is on and an office moves to an address that isn't listed. The allowlist blocks requests from that address until someone adds it. The Claude Admin API's IP allowlist endpoints (beta) let your own systems make the addition. They edit the same list that appears on the settings page in the Claude Console or claude.ai.

1. **Pick a machine that is still allowed.** While the allowlist is on, reads and writes must come from a listed address, so the new office can't run this fix. IPv4 and IPv6 each need their own range, so check which one the machine uses.
2. **Read.** `GET /v1/organizations/ip_allowlist` returns an `ip_allowlist` object holding `ip_ranges`, an `ip_ranges_version` that identifies this list, and `enforcement`, the allowlist's state.
3. **Write everything back, plus the office.** `POST /v1/organizations/ip_allowlist` replaces the entire list. It requires `ip_ranges` and the version you just read. A range you omit is removed, which can block your users and other systems.

With the Python SDK, where `192.0.2.0/24` stands for the new office:

```python
import anthropic

client = anthropic.Anthropic()

current = client.beta.organization.ip_allowlist.retrieve()

updated = client.beta.organization.ip_allowlist.update(
    ip_ranges=[*current.ip_ranges, "192.0.2.0/24"],
    ip_ranges_version=current.ip_ranges_version,
)
print(f"ranges: {', '.join(updated.ip_ranges)}")
```

In a Claude Console organization, run the write with an access token.

4. **Wait, then verify.** Allow up to 15 minutes for the change to reach traffic. Some connections in Claude Enterprise take longer. Watch applications for 403 responses, and add any address you missed, such as an IPv6 range that the office also uses.